Last night's job comparing subcontractor bids cost a construction-estimating startup more than expected, and the developer already has the agent's prompt open to trim it.

The job was a finished dynamic workflow run in Claude Managed Agents (beta), where the agent writes a workflow and spreads work over threads. Improving its quality, cost or speed goes in this order:

1. Read what takes no paid turn: the phases in `workflow_run.created`, each thread's first input (`agent.thread_message_received`), and the `system` of each agent that the workflow defined.
2. Read the workflow that this run used by asking the agent to print it. This is a paid turn, and the result is the agent's copy.
3. Only then edit the agent or the client code.

If the workflow can't be obtained, or the turn isn't worth paying for, the edit can still be made as an inference from the run's events and threads.